Before requesting a chart from BigQuery or Snowflake in Slack, a user may want to confirm that the channel is connected to the data warehouse. Asking `@Claude what can you access from this channel?` puts that question to Claude Tag and shows the channel's connections. When the needed connection is absent, the fix goes through an admin, who can add the missing connection to that channel.